**What exactly starts on my machine when I add `--web` to `ant beta:sessions connect`?**

*Also, can it please not pop open a browser?*

The `ant` CLI starts a local server on `127.0.0.1` that serves the Console's session viewer for your Managed Agents session. It prints the URL and opens your browser, and `--no-browser` skips the opening:

```sh
ant beta:sessions connect sesn_011CZkZAtmR3yMPDzynEDxu7 --web --no-browser
```

The server stays up until you press Ctrl+C. The page communicates only with the local `ant` process, and that process makes the API calls, which means your credentials never leave the CLI. If you open the link by hand, be prompt: the URL works once, within two minutes.